**Moving people in and out of a team's workspace**

When an engineer leaves one team's workspace but stays in the Claude Console organization, only the workspace membership should end. The Admin API handles that with `members.remove()`, which has no effect on organization membership. For a change of responsibilities within the workspace, `members.update()` sets a different workspace role. To bring someone in, pass the workspace ID, the user ID, and a role to `members.add()`. All three live under `client.beta.organization.workspaces` in the Anthropic Python SDK, version 1.1.0 or later, and run with an admin credential.

```python
if teammate:
    client.beta.organization.workspaces.members.add(
        workspace.id, user_id=teammate.id, workspace_role="workspace_developer"
    )
```